A newer Claude model is available, and the maintainers of a document summarizer want to know if they should adopt it. They first write benchmark tests built around summarization, since nothing in the process matters more than a good evaluation set. Next they run their real prompts and data, compare how each model performs, and finally balance performance against cost. Those four activities are the recommended way to decide whether to upgrade or change Claude models.